**Compaction or context editing: which should I reach for first on the Claude API?**

Start with server-side compaction. For most use cases it is the primary strategy for managing context in long-running conversations. Context editing, which is in beta behind the `context-management-2025-06-27` header, serves specific scenarios where you need finer control over exactly which content is cleared. One such scenario is an agent with heavy tool use whose old tool results are no longer needed, which suits tool result clearing (`clear_tool_uses_20250919`). Another is deciding how many thinking blocks from earlier turns to preserve, which suits thinking block clearing (`clear_thinking_20251015`). If you have no particular content type to target, compaction is the usual choice.